**Design note: an example URL policy for the browser toolset (Python)**

The browser toolset in the Anthropic Python SDK (beta) can check the URLs that Claude passes to `navigate` through a URL policy. The policy is a function of a `BetaURLContext` and a URL string, given to the toolset constructor as `url_policy`. Raising `ToolError` with a message refuses the URL; returning nothing lets it through. `ToolError` lives in `anthropic.tools`, while `BetaURLContext` lives in `anthropic.tools.browser`.

Anthropic's example illustrates the idea and is not a production policy:

```python
import re
from urllib.parse import urlsplit

from anthropic.tools import ToolError
from anthropic.tools.browser import BetaURLContext

ALLOWED_HOSTS = ("example.com", "iana.org")
SCHEME_PREFIX = re.compile(r"[a-z][a-z0-9+.-]*:", re.IGNORECASE)


def is_allowed(url: str) -> bool:
    if url.lower() == "about:blank":
        return True
    with_scheme = url if SCHEME_PREFIX.match(url) else f"https://{url}"
    try:
        parts = urlsplit(with_scheme.replace("\\", "/"))
    except ValueError:
        return False
    host = parts.hostname or ""
    listed = any(host == name or host.endswith(f".{name}") for name in ALLOWED_HOSTS)
    return parts.scheme in ("http", "https") and listed


def url_policy(context: BetaURLContext, url: str) -> None:
    if not is_allowed(url):
        raise ToolError(f"blocked: {url} is not on an allowed host")
```

Several choices shape it. The blank page `about:blank` always passes. A missing scheme becomes `https://`, and the example driver's backend makes the same addition, since `navigate` receives an allowed URL in the form Claude wrote it. Backslashes turn into slashes before parsing because browsers treat `\` as `/` in web URLs. Anything that fails to parse is refused.

Host matching requires equality or a dot-prefixed suffix: `www.example.com` passes and `notexample.com` does not. Only `http` and `https` are accepted.